**Where failing thinking can be dropped without an error**

The same edited conversation can behave differently depending on how it is submitted to Claude. Sent as a regular request to Claude Sonnet 5.6 with `prefix_mismatch_behavior` unset, thinking blocks whose preceding content changed cause a 400 error. Submitted as a batch item with the setting still unset, the conversation produces no error, and its failing blocks can be dropped by the API. This exception to the per-model prefix check results belongs to the Message Batches API.